Two on, one off: those are the defaults when an agent's multiagent config in the Claude Managed Agents beta names only its type. Subagents and workflows are active without being mentioned, and the advisor is not. Enabling the advisor takes `{type: "enabled"}` together with a `model`, which is mandatory in that case. Any member can be turned off explicitly with `{type: "disabled"}`. Agents that already exist might show an older type, `coordinator`. The defaults described here apply to the `multiagent` field when its type is `multiagent_20261001`.